**Connecting to the Datadog REST API with the datadog-api skill**

Anthropic's claude-tag-plugins repository on GitHub contains a datadog plugin, and that plugin includes a skill named datadog-api. The skill's file `references/api.md` is an endpoint reference for the Datadog REST API. It covers fourteen areas: validation and org, metrics, logs, monitors, downtime, dashboards, SLOs, events, APM/traces, incidents, notebooks, hosts and tags, users and teams, and RUM.

Every request described there goes to a base URL written `${DD_API}`. For an organization on Datadog's US1 site, that is `https://api.datadoghq.com`. Organizations elsewhere substitute their own site: `us3.`, `us5.`, `datadoghq.eu`, `ap1.`, `ap2.` or `ddog-gov.com`. Three headers accompany requests:

```
DD-API-KEY: ${DD_API_KEY}
DD-APPLICATION-KEY: ${DD_APP_KEY}      # required for nearly all endpoints below
Content-Type: application/json          # on any request with a body
```

The API key and the application key are separate credentials, and three endpoints in the validation and org group show how requirements vary. `GET /api/v1/validate` tests the `DD-API-KEY`, answers `{"valid": true}`, and works without an application key. `GET /api/v1/org` reports the organization's settings and ID. `GET /api/v2/api_keys` lists API keys, and it requires an admin application key.

```
curl -H "DD-API-KEY: ${DD_API_KEY}" "${DD_API}/api/v1/validate"
```

One detail of URL handling affects many calls. A large number of query parameters contain square brackets, for example `page[size]` and `filter[query]`. These need either `curl -g` or percent-encoding. The skill has a helper called `ddog`, whose `-g` takes care of bracketed parameters.